**`additionalProperties: false` and string format filtering**

`additionalProperties: false` is added to all objects in a schema by most Claude SDK helpers for structured outputs, as one step of schema transformation. The next step filters string formats, leaving only those on the supported list. Both edits come on top of removing unsupported constraints and recording them in descriptions. Schemas built with the Java SDK don't go through transformation. An object in the sent schema carries the setting like this:

```json
{
  "type": "object",
  "properties": { "title": { "type": "string" } },
  "additionalProperties": false
}
```